**I'm new to this and have a plugin marketplace sitting in a folder on my laptop. A coworker said that if I upload it to the Claude API for validation, it gets saved to our organization as part of the check. True?**

Your coworker is mistaken about the saving. Validate Plugin Marketplace Archive, a beta organization endpoint in the Claude API, checks whether a plugin marketplace would synchronize into claude.ai, and it does so without connecting or storing that marketplace.

```
POST /v1/organizations/plugin_marketplaces/validate_archive
```

What you upload is a `.zip` of the marketplace directory, so compress the folder on your laptop first. For a marketplace kept in a public GitHub repository, the matching check is `POST /v1/organizations/plugin_marketplaces/validate_repository`.